A single-shot `query()` call in the Claude Agent SDK does two things when a session ends in error: it yields the error result message, then it raises in Python or throws in TypeScript. Reaching the turn limit (`max_turns` in Python, `maxTurns` in TypeScript) is one such ending. Placing the whole message loop inside `try`/`except` or `try`/`catch` lets the program exit cleanly.

```python
from claude_agent_sdk import query, ClaudeAgentOptions

async def main():
    try:
        async for message in query(
            prompt="Build a complete authentication system with todos",
            options=ClaudeAgentOptions(max_turns=15),
        ):
            print(message)
    except Exception as error:
        print(f"Session ended with an error: {error}")
```